**Decision Guide: Keep, Schedule or Replace an Earlier Claude Model**

An application that names an earlier Claude model faces one of three situations. The statuses here are those of the Claude API, Claude Platform on AWS, Claude Models on Google Cloud (Anthropic managed) and Microsoft Foundry. Amazon Bedrock and Claude Models on Google Cloud (Google managed) run their own schedules.

**If the model is superseded but still served, existing code can keep it.**
Claude Fable 5.1 (`claude-fable-5-1`) and Claude Mythos 5.1 (`claude-mythos-5-1`) are in this group. New projects should prefer `claude-fable-5-2` and `claude-mythos-5-2`, the latter being open to verified organizations only. Claude Haiku 4.5 belongs here too, under the ID `claude-haiku-4-5`.

**If the model is deprecated, which means retiring soon, schedule the move.**
Claude Opus 4.5 (`claude-opus-4-5`) has a fixed date: it retires on 2027-01-22, and `claude-opus-5-6` is the suggested destination. Claude Mythos Preview (`claude-mythos-preview`) is deprecated with its date still to be announced. Its successor is `claude-mythos-5-2`, so a request for "mythos preview" should be answered with that ID, again subject to organization verification.

**If the model is retired, it is no longer available and must be replaced.**
Claude Haiku 3.5 and Claude Haiku 3 are examples. For both, the suggested model is `claude-haiku-5-5`.

| Model in use | Situation | Where to go |
|---|---|---|
| Fable 5.1 | Still served | `claude-fable-5-2` for new work |
| Mythos 5.1 | Still served | `claude-mythos-5-2` for new work |
| Haiku 4.5 | Still served | No move forced |
| Opus 4.5 | Deprecated | `claude-opus-5-6` |
| Mythos Preview | Deprecated | `claude-mythos-5-2` |
| Haiku 3.5, Haiku 3 | Retired | `claude-haiku-5-5` |